# Line-by-line commentary on a two-tool Python request

The call below uses the Python SDK and the Messages API to give `claude-opus-5-6` both web search and web fetch.

```python
client = anthropic.Anthropic()

response = client.messages.create(
    model="claude-opus-5-6",
    max_tokens=4096,
    messages=[
        {
            "role": "user",
            "content": "Find recent articles about quantum computing and analyze the most relevant one in detail",
        }
    ],
    tools=[
        {"type": "web_search_20250305", "name": "web_search", "max_uses": 3},
        {
            "type": "web_fetch_20250910",
            "name": "web_fetch",
            "max_uses": 5,
            "citations": {"enabled": True},
        },
    ],
)
print(response)
```

**The user message.** It contains a topic and no link. Claude Opus 5.6 (`claude-opus-5-6`) handles it in four steps: it searches for relevant articles, selects the most promising results, fetches their full content, and writes a detailed analysis with citations.

**The first tool.** `web_search_20250305` supplies the candidates, and its `max_uses` is 3. The same tool also serves requests that name one specific page without a URL. Given "read the README from the anthropics/anthropic-sdk-python repository", the model locates the page through web search and then fetches the result.

**The second tool.** `web_fetch_20250910` is the basic web fetch version, which reads the full content of the chosen results. It has its own `max_uses`, set to 5.

**The `citations` setting.** `{"enabled": True}` turns on citations for fetched content.

**A portability warning.** The `max_uses` and `citations` keys on the fetch tool belong to the Messages API. Web fetch in Managed Agents does not offer `max_uses`, `citations` or `cache_control`, so an application that relies on a fetch cap or on citations should keep this request in the Messages API.